The `system` parameter of a Claude API request supports prompt caching when it is structured as a text block with cache control rather than as a plain string. In this Python code, `system` is the prompt string and `params` holds the request parameters:

```python
if system:
    params["system"] = [
        {
            "type": "text",
            "text": system,
            "cache_control": {"type": "ephemeral"}
        }
    ]
```

The string becomes the `text` value of a block in a list, and `cache_control` marks it for caching.